**How do I change the way Claude Code prints the time after a turn finishes? I mean the "done 6:05 PM" bit.**

That comes from the `timeFormat` setting. It decides how Claude Code writes the times shown in its interface, which includes the `done 6:05 PM` at the end of each turn duration message and the timestamps in the transcript viewer. The key works in every settings file: user (`~/.claude/settings.json`), project (`.claude/settings.json`), local (`.claude/settings.local.json`), or the managed settings your organization deploys. If you never set it, the value is `"auto"`. You need Claude Code v2.1.257 or later. For a 24-hour clock, add this:

```json
{
  "timeFormat": "24-hour"
}
```